**Reasons an existing model cannot be reused for a quote**

Seven problems stop the `rfq-to-quote` skill in Claude for Manufacturing from adapting another part's model. Four concern the model's availability: it is absent from the files, it cannot be found, the user is unable to open it, or it has unsaved changes. One concerns fit, namely a difference from the drawing that no driving parameter controls. Two concern the result: a failed regeneration, or values read back that disagree with the customer's drawing. In any of these cases the line is built from the drawing as C2, which is the fallback for Path B.